**Q: We're moving from my individual Claude Pro plan to a Team plan mid-month. Do I have to cancel Pro and file a ticket to recover the days I've already paid for?**

You don't need to do either. Upgrading to Team from a Claude Pro, Max, or Ultra plan cancels the individual subscription automatically, and you get a prorated refund covering the unused part of the billing period without requesting it. Prepaid usage credits on your individual account are refunded too. The exception is a subscription bought through the Apple App Store: it can't be upgraded in place, must be cancelled in your Apple ID settings first, and only Apple can refund it.